Before tidying his workspace, an operations manager at a furniture maker pauses. He is about to delete dozens of finished agent sessions, and he is unsure what happens to the price lists he supplied and the quotes the agents wrote.

Claude Managed Agents treats the two kinds of file differently. Files he uploaded through the Files API are independent resources. They survive session deletion, and he can delete them himself at any time, so the price lists remain until he removes them.

Files that a session produced are scoped to that session and are deleted with it. The quotes would therefore disappear. To keep them, he lists each session's outputs with `/v1/files?scope_id=<session_id>` (this filter needs the `managed-agents-2026-04-01` header), downloads them from `/v1/files/:id/content`, and deletes the session only afterwards.